Running the claude-quickstarts `openshell/` sandbox demo on a host that is a Kubernetes pod, for instance a CI runner or a cloud dev environment, requires forcing the Docker driver. Either put `OPENSHELL_COMPUTE_DRIVER=docker` in the gateway's environment or write `compute_driver = "docker"` under `[openshell.gateway]` in `gateway.toml`, then restart the gateway. Without the pin, the log ends in `sandboxes.agents.x-k8s.io is forbidden`. The cause is automatic driver selection, which goes in the order Kubernetes, Podman, Docker, and reads the pod's `KUBERNETES_SERVICE_HOST` variable as meaning Kubernetes. That selection is how the NVIDIA OpenShell gateway behaves when no compute driver is configured.